**Q: I'd like to time tool calls with hooks. How do I pair a "before" event with the right "after" event?**

Use the tool use ID, the second argument to every Claude Agent SDK hook callback. It correlates the `PreToolUse` and `PostToolUse` events for the same tool call. Its type is `str | None` in Python and `string | undefined` in TypeScript, so handle the case where it's missing.

```python
import time

started = {}

async def before(input_data, tool_use_id, context):
    if tool_use_id:
        started[tool_use_id] = time.time()
    return {}

async def after(input_data, tool_use_id, context):
    if tool_use_id in started:
        print(time.time() - started.pop(tool_use_id))
    return {}
```

Register `before` on `PreToolUse` and `after` on `PostToolUse`. `PostToolUse` fires when a call succeeds, while failures trigger `PostToolUseFailure`.